Oskar, a systems administrator, is writing a handover note for his successor. He wants it to show each job-based access level in the organization and what that level allows, generated by code.

The Anthropic Python SDK exposes RBAC (role-based access control) roles through three read methods, which suits a report like his.

```python
# client: an Anthropic Python SDK client
roles = client.organization.rbac_roles.list()
role = client.organization.rbac_roles.retrieve(rbac_role_id)
perms = client.organization.rbac_roles.permissions.list(rbac_role_id)
```

`list(**params)` calls GET /v1/organizations/rbac_roles and returns `SyncPageCursor[RBACRole]`. `retrieve(rbac_role_id)` calls GET /v1/organizations/rbac_roles/{rbac_role_id} and returns an `RBACRole`. `permissions.list(rbac_role_id, **params)` calls GET /v1/organizations/rbac_roles/{rbac_role_id}/permissions and returns `SyncPageCursor[RBACRolePermission]`. If Oskar later wants to edit a role, `client.organization.rbac_roles` will not do it, because it has no create, update or delete method.